`com.anthropic.core.http.Headers` is the type that carries request headers into webhook verification for Claude Managed Agents (beta) in the Anthropic Java SDK. Its builder's `putAll` method accepts the headers as a `Map<String, List<String>>`, and the built object is passed to `.headers(...)` on the builder of `com.anthropic.core.UnwrapWebhookParams`.

```java
import com.anthropic.core.UnwrapWebhookParams;
import com.anthropic.core.http.Headers;

var params = UnwrapWebhookParams.builder()
    .body(rawBody) // the request body as received
    .headers(Headers.builder().putAll(requestHeaders).build())
    .build();
```